**No link from training data to a particular person**

Anthropic makes no connection between a specific individual and the personal details, such as names or contact information, that happen to be picked up in the content gathered for training Claude. Those details may be present in the material, but Anthropic does not tie them to a person. The practice applies to what Anthropic describes as personal data incidentally collected in its training data.